`sandbox.failIfUnavailable` is a Boolean setting in Claude Code with a default of `false`. It applies when `sandbox.enabled` is `true`, which turns on the sandbox that isolates Bash commands from your filesystem and network. Set to `true`, it makes Claude Code exit with an error at startup if the sandbox can't start, either because the platform doesn't support it or because the dependency check fails. One exception exists: in an Anthropic-hosted environment, Claude Code can start anyway and run commands unsandboxed despite the `true` value.

```json
{
  "sandbox": {
    "enabled": true,
    "failIfUnavailable": true
  }
}
```